**Signed the Claude Enterprise contract last month. No Tunnels entry under Organization settings. Bug?**

Most likely your organization hasn't been given access yet. MCP tunnels, which connect claude.ai to private Model Context Protocol (MCP) servers, don't come switched on with the Enterprise plan. Anthropic enables them per organization, and nobody in your organization can turn them on in claude.ai.

Ask your Anthropic account team, which is the only way to get access, and include the organization ID from **Organization settings > Organization and access**. Once access is granted, members with the Owner or Primary Owner role see **Tunnels** in **Organization settings**. Some compliance configurations, such as the HIPAA configuration, rule tunnels out even on Enterprise.